The owner of a small consultancy bills clients for research done with Claude Managed Agents. She wants to know which part of a session consumed the most, and she has been estimating from the length of the output.

The beta List Session Threads endpoint (`GET /v1/sessions/{session_id}/threads`) gives figures per thread. Anthropic's example response has this `usage` object:

```json
"usage": {
  "active_seconds": 0,
  "cache_creation": {
    "ephemeral_1h_input_tokens": 0,
    "ephemeral_5m_input_tokens": 0
  },
  "cache_read_input_tokens": 0,
  "input_tokens": 0,
  "list_cost": {
    "amount": "2500",
    "currency": "USD"
  },
  "output_tokens": 0,
  "server_tool_use": {
    "web_fetch_requests": 0,
    "web_search_requests": 3
  }
}
```

It covers input, output, cache-read and cache-creation tokens, active seconds, list cost, and counts of web fetch and web search requests. The `amount` in `list_cost` is a string, so her code has to convert it before adding up threads.